**`makeColors`: what it is and how to get it**

`makeColors` is a function for Claude Code mods that builds a theme from a few hex colors, used to recolor the Desktop app's Code tab (Claude Code v2.1.324 or later there). To put it in a mod named `paper`, start a local session in the Code tab and enter:

```text
copy make-colors.js and make-colors.d.ts from your plugin-authoring skill into ~/.claude/skills/paper/hooks/
```

Afterward, check that both `make-colors.js` and `make-colors.d.ts` are in `~/.claude/skills/paper/hooks/`.